**Question:** We run long codebase investigations with Claude. `high`, `xhigh` or `max`? The names alone don't tell me much.

**Answer:** All three are effort levels, the main control for adaptive thinking (Claude deciding per request whether and how long to reason). They differ like this:

- `high`: Claude thinks on most requests that gain from it and goes deep on complex ones.
- `xhigh`: thinking comes more readily and runs deeper than at `high`. This level is meant for long exploration, which matches your investigations.
- `max`: the most readily and the most deeply of any level. Nothing limits the length of that thinking except `max_tokens`.

From `high` upward, Claude is more likely to consume all of `max_tokens`, so leave room in that limit. None of the three guarantees a thinking block.